**Q: Which of my channels are at risk of having their Claude Tag record swapped out by someone in claude.ai?**

Only bare ones. In the Claude Tag API (beta, for Claude Enterprise organizations only), replacement can occur when a person sets a channel up again in claude.ai with read-only mode off, and it changes the `slch_` ID. A channel qualifies only if it was set up with no settings (by Claude's first use, by adding Claude in Slack, or by a request with no settings, for example) and nothing has been stored since. A stored setting or an attached Claude Tag Bundle rules replacement out.

Two values don't count as stored: the model that a code channel starts with, and a reply mode that a person chose in Slack, even when a read returns it.